A new laptop, a Kubernetes cluster and a plan for an elevator-maintenance scheduling agent are all that a field-service developer has on Monday morning. He wants to run the agent stack on his own infrastructure and doesn't know how to obtain the software.

The product is self-hosted Claude Managed Agents, and both it and its release archive download require access. He requests that access from his Anthropic account team. If he already belongs to a Claude Console organization that has access, he signs in to the Claude Console and switches to that organization.

Once the archive is downloaded, he extracts it and runs every Kubernetes install command from its top directory. The laptop needs five tools: `helm`, `kubectl`, `docker buildx`, `openssl`, and the `ant` CLI.